# Design note: one log format for three Claude Code hook events

We want a single log fed by three Claude Code hook events: `StopFailure` (an API error ended the turn), `Interrupt` (an interrupt ended it; v2.1.335 or later), and `TeammateIdle` (an agent team teammate is about to go idle). Each supplies the common input fields plus its own, and this note records which ones we keep.

**StopFailure.** We store `error`, the error type, which also serves for matcher filtering. The columns for `error_details` and `last_assistant_message` can be empty, since both fields are optional. A typical `error_details` value is `"429 Too Many Requests"`.

**Interrupt.** Reports group by `reason`, which has four values:

| `reason` | Meaning |
| :- | :- |
| `stop` | `Esc`, `Ctrl+C`, or a stop request reached Claude while it worked |
| `permission_denied` | A denial ended the turn, `Esc` at a permission prompt included |
| `rewind` | The user rewound to an earlier message, or edited a prompt Claude had declined |
| `other` | Any other cause |

We also keep `via` to separate interrupts from the session's own terminal (`terminal`) from requests sent by an app or service such as an Agent SDK program (`client`). It is optional, so its column can be empty too. Our test row is an `Esc` press during a response, which yields `"source": "user"`, `"reason": "stop"`, and `"via": "terminal"`.

**TeammateIdle.** Rows are labelled with `teammate_name`, the teammate going idle. We exclude `team_name`, because that session-derived name is deprecated and scheduled for removal in a future release. We record `agent_id`, which identifies the in-process teammate, only as supplementary data: it needs Claude Code v2.1.290 or later and can be missing.